**New support hire here. People say "cap," "limit" and "default" in Linked billing tickets. Are those one thing or several?**

They're three separate settings in Linked billing, the Claude Platform OAuth beta feature that bills an app's usage to a customer's Claude organization:

- **App spend cap:** the US dollar amount that limits what one app can bill the customer each month. The approval page calls it a monthly spend limit.
- **Organization's Monthly spend limit:** covers all of the organization's usage and is set under Spend limits at https://platform.claude.com/spending/spend-limits.
- **Default cap:** applies in full to each linked app that has no cap of its own.

An app's cap is allowed to be higher than the organization's limit.